# Worked example: trimming Claude Code instructions in a monorepo

Priya works in one package of a large monorepo at `/home/user/monorepo`. Her Claude Code sessions pick up a top-level CLAUDE.md instruction file and a rules directory owned by another team, and neither relates to her package. The `claudeMdExcludes` setting exists for this case: it skips chosen files by path or glob pattern.

**Step 1: pick a layer.** User, project, local, and managed policy settings all accept `claudeMdExcludes`, and their arrays merge, so her entries join any defined elsewhere. She wants the change on her machine alone and therefore edits `.claude/settings.local.json`.

**Step 2: write the patterns.** Matching uses glob syntax against absolute file paths.

```json
{
  "claudeMdExcludes": [
    "**/monorepo/CLAUDE.md",
    "/home/user/monorepo/other-team/.claude/rules/**"
  ]
}
```

The first entry drops the top-level CLAUDE.md, and the second drops the other team's rules directory.

**Step 3: handle a symlinked rule.** Her package also has a linked rules file:

```bash
ln -s ~/company-standards/security.md .claude/rules/security.md
```

To exclude it, she can write a pattern against its path under `.claude/rules/` or against the link target, since a match on either path excludes the file. The same holds when the directory, rather than the file, is the link. Before v2.1.239, only a pattern matching the link target excluded the file, so on those versions she would target the file in `company-standards`.

**What remains.** If her organization deploys a managed CLAUDE.md to the machine, no `claudeMdExcludes` pattern can skip it.